`session.error` is an event type on the stream of a Claude Managed Agents session (beta). The interactive shell loop for Anthropic's `ant` CLI (2.14.1 or later, with `jq`) reports it without exiting, because the session may retry. The stream's `--transform` maps `error.message` to a field named `err`, and the loop prints that field, falling back to `unknown`. The branch of the loop's `case` statement has no `break`:

```sh
session.error) printf '\n[Error: %s]\n' "$(jq -r '.err // "unknown"' <<<"$event")" ;;
```